The anthropic-sdk-rust repository is mostly generated from the OpenAPI spec, with hand-written code on top. Generated files carry no marker comment, and many of them contain hand-written methods, imports and whole blocks. A file's location therefore doesn't tell a contributor who owns a given line. The repository's CLAUDE.md lists this among rules that don't depend on the language, and it says the SDKs for the Claude API in other languages carry the same text.